"I only need help with leads today, but next month I'll want invoices and the calendar too. Will I be stuck with a tool that does one thing?" The question comes from a freelance wedding photographer who runs her bookings in GoHighLevel.

Despite its name, the Lead Follow-Up for GoHighLevel plugin reaches further than leads. According to its listing in the Claude marketplace, a user gets all MakeBox tools for GoHighLevel, not only lead follow-up. The listing puts the total at more than 700 actions, for contacts, conversations, calendars, deals, workflows, invoices, emails, social posts and more.

Calendars and invoices are both on that list, so by MakeBox's description the photographer's next two needs fall within the same plugin she would add for answering leads.